### Can I grab the full message first and replay the text later?

*My plan with the Anthropic Ruby SDK was to save Claude's complete message to my database right away, then loop over the text pieces to animate them on screen. I figured the stream object keeps the pieces around for a second pass.*

That plan leaves your screen blank. `stream.accumulated_message` waits until the stream from the Claude API has ended, and a consumed stream gives `stream.text` nothing to yield. Swap the two steps: display the text first, then fetch the message you want to save.

```ruby
# stream comes from client.messages.stream
stream.text.each { |text| print(text) }  # first
message = stream.accumulated_message     # second, waits for the end
```

In the reverse order, the `stream.text` loop produces no text.